**Can the Ruby SDK run the tool loop for me?**

I'm tired of checking stop reasons and sending results back by hand. Is there something in the Anthropic Ruby SDK that just does it?

**Answer:** The auto-looping tool runner does that. It is in beta, and it executes your tools automatically and continues the conversation. Call `client.beta.messages.tool_runner`:

```ruby
class CalculatorInput < Anthropic::BaseModel
  required :lhs, Float
  required :rhs, Float
  required :operator, Anthropic::InputSchema::EnumOf[:+, :-, :*, :/]
end

class Calculator < Anthropic::BaseTool
  doc "i am a calculator and i am good at math"
  input_schema CalculatorInput

  def call(expr)
    expr.lhs.public_send(expr.operator, expr.rhs)
  end
end

tool = Calculator.new

client.beta.messages.tool_runner(
  model: "claude-sonnet-5-6",
  max_tokens: 1024,
  messages: [{role: "user", content: "What's 15 * 7?"}],
  tools: [tool]
).each_message { puts _1.content }
```

The `each_message` block processes each message after Claude responds, and this one prints its content.